**After upgrading Claude Code, one of my old hooks started blocking calls that used to go through. I haven't edited it. Could the update be responsible?**

It could, if the upgrade took you to 2.1.326 or past it. Look at whether the hook prints this in its output:

```
"decision": "block"
```

Claude Code 2.1.326 changed a hook's `"decision": "block"` to hold in more cases. The changelog warns of exactly your symptom: a hook that always prints one may start blocking calls. If yours prints it on every run, change the hook to print it only when the call should be stopped. The same release shows a hook that stops Claude in yellow in the transcript, with the reason under it.